**Claude Approvals**

Claude Approvals is a check on GitHub pull requests that reports who still has to approve. Its decisions follow a policy, which is a file in the repository. The policy can set how many people have to approve a change to a given path and where Claude may approve. Approvals is in public beta for Claude organizations on Team and Enterprise plans, as part of Claude Ship. It is separate from the permission prompts that appear in a Claude Code session.